**Q: A coworker told me the Astravue App for Claude is meant to replace our Astravue workspace, so we'd have to rework how the team operates. Is that how it's pitched?**

That is not how it is described. The Astravue App's listing in the Claude marketplace says the app complements your Astravue workspace and that its tools work "alongside the workflows your team already uses." The tools span nine areas: tasks, subtasks, dependencies, custom fields, statuses, tags, time tracking, saved filters and workspace members. The app gives you access to your Astravue workspace from Claude, and each request runs with your own Astravue permissions.